**Q: How do I share one Claude Tag credential across five Slack channels without entering it five times?**

There are two ways. The first is a dedicated bundle, meaning a named set of access that holds only this connector. Add the connector to that bundle, then add each of the five channels under the bundle's **Where it applies**.

The second is adding the connector on the **Claude's connectors** tab under **Claude's access** in **Organization settings > Claude Tag**. Be careful with this route: a service's first credential added there is switched on in every workspace and channel the moment you save. Go straight to the connector's page after saving and choose its places under **Assign access**.